The analytics layer of TreppMCP, Trepp's connector on the Claude marketplace, offers benchmarking, comparables, market aggregates, risk and performance measures, and cash flow analysis. Trepp exposes these as callable capabilities, meaning functions that an AI agent can invoke. According to Trepp, the agent can compose them into "real analytical workflows, not static reports."